**Briefing: the Chariot plugin for Claude**

**What it is.** Chariot is a plugin listed in the Claude marketplace at claude.com/marketplace/plugins/chariot. Its listing carries the tagline "Manage your nonprofit's DAF donations and deposits," and the plugin lets a nonprofit handle those donations, its deposits and its gift processing directly from Claude.

**Who it is for.** The intended users are nonprofits and their finance teams. According to the listing, Chariot brings a nonprofit's entire donation workflow into the conversation. The listing names four parts of that workflow: records, deposits, reconciliation and reporting.

**What a user does first.** The plugin works with the nonprofit's Chariot account, which the user connects. With the account connected, the user can do the following with donations:

- look them up
- create them
- reconcile them
- edit their details

Checks received by mail can also be processed through the plugin.

**How access is granted.** The listing states that the plugin uses secure OAuth access, OAuth being the authorization method through which the user grants the plugin its permissions. By the listing's description, that access is "scoped to exactly the data and actions you authorize." The scope therefore has two parts, the data on one side and the actions on the other, and the user's authorization sets both.